A parking-garage operator runs a Go service in which Claude can waive overstay charges. The attendant has to be able to block a waiver. Browsing the Claude API Go SDK's tool runner (beta), the developer finds `AppendMessages` and plans to insert a refusal from the loop before the tool executes.

That plan fails. Some SDKs offer a take-over, where code inspects the yielded tool call and sends the assistant message plus a `tool_result` for every call itself. Go has none, and `AppendMessages` doesn't take over, so it does not stop the function. On the Go runner, the check has to live in the tool's handler: the handler gets the attendant's decision first and returns a "user declined" result instead of waiving the charge. If the approval step should sit in the loop itself, the recommended route is a manual agentic loop.